Why does the Claude Platform Admin API still return keys for a workspace that was shut down last month? Those keys remain in the listing with an archived marking, just as the workspace's historical data is kept for reporting even though the workspace has been deactivated. This is the outcome of **Archive workspace**, an irreversible command in the workspace's three-dot **More actions** menu in the Claude Console.